**We created a credential with the Claude Tag API, and our rotation job replaced its secret without trouble until today. Surely something we added by API stays editable by API?**

That isn't guaranteed. In the Claude Tag API (beta, for Claude Enterprise organizations only), a change that someone makes in claude.ai can turn a Bundle credential that you added into a read-only one. From then on its `read_only` field is `true`, and the API can't rotate its secret: the update returns `400` with `credential_read_only`.

Fetch the credential and check `read_only`. If it's `true`, ask who edited it in claude.ai, and make further changes there. Having the rotation job test that field first lets it flag these credentials for a person.